**Budgeting 300 requests per minute across Plugin reads**

A Claude Enterprise integration that pages through plugin marketplaces while also making other Plugin reads and validation calls has one pool of 300 requests per minute to spend, not a separate pool per endpoint. The pool belongs to the organization where the key was created, or to the parent organization for a key without its own organization. This is the shared rate limit of the Claude API's Plugins API, and `GET /v1/organizations/plugin_marketplaces` draws from it.